**Q: DestVI is deconvolving my spatial data badly. My reference shares only about 600 genes with it, and I suspect that's too few. Is it?**

It is below the mark. The scvi-tools troubleshooting guide in Anthropic's Bio-Research plugin (anthropics/knowledge-work-plugins) says the reference and spatial datasets should have more than 1000 genes in common. Gene overlap is one of three checks it gives for poor DestVI deconvolution. The reference should also be tissue-matched and contain all cell types expected in the spatial data. To check reference quality, the guide suggests counting the cells per type.

```python
common_genes = adata_ref.var_names.intersection(adata_spatial.var_names)
print(f"Common genes: {len(common_genes)}")  # Should be >1000

print(adata_ref.obs['cell_type'].value_counts())
```